Documentation lookup and focus areas each have a pair of tool names in a Claude marketplace plugin for customer feedback: `search_documentation` with `read_documentation_article`, and `find_focus_areas` with `review_focus_area`. The same list holds `query_support_iq` and `query_manual_qa`. All six belong to Unwrap, whose listing shows 24 tools in total and ends with `find_focus_areas`.